**`input_tagging` is off by default**

`input_tagging` is the key in a Bedrock upstream's `guardrail` block that makes the Claude apps gateway add input tags, which mark text for an Amazon Bedrock guardrail to evaluate. Without it, the gateway adds no tags to prompts. Any guardrail filter that Bedrock applies only to tagged input therefore doesn't run on gateway traffic until the key is set. It requires Claude Code v2.1.316 or later on the gateway server, and Amazon Bedrock's documentation on input tags says which filters depend on them.